# Design note: Claude Code behind a gateway that fronts a cloud provider

**Baseline.** A typical LLM gateway rollout for Claude Code gives every developer machine a credential and `ANTHROPIC_BASE_URL`, the variable that directs model requests to the gateway. Whether an administrator delivers the values through managed settings or developers enter them by hand, the set of variables is the same. A gateway in front of a cloud provider changes three things.

**Address.** When the gateway fronts Amazon Bedrock, Google Cloud's Agent Platform, Microsoft Foundry, or the Claude Platform on AWS, Claude Code reaches it through a provider-specific base URL, set together with that provider's variables:

* `ANTHROPIC_BEDROCK_BASE_URL`
* `ANTHROPIC_VERTEX_BASE_URL`
* `ANTHROPIC_FOUNDRY_BASE_URL`
* `ANTHROPIC_AWS_BASE_URL`

Using one of these is the exception to including `ANTHROPIC_BASE_URL` in every rollout. With Amazon Bedrock and Google Cloud's Agent Platform, Claude Code also changes to the provider's native request format.

**Beta fields.** Claude Code sends headers and body fields for pre-release capabilities. If the gateway forwards to an Amazon Bedrock or Google Cloud's Agent Platform upstream that rejects beta fields, distribute `CLAUDE_CODE_DISABLE_EXPERIMENTAL_BETAS`, which stops Claude Code from sending them.

**Model names.** The gateway may route names that differ from Claude Code's defaults, or you may want background functionality on a different model. `ANTHROPIC_MODEL` sets the name requested for the main session, and `ANTHROPIC_DEFAULT_HAIKU_MODEL` sets the one for background traffic. The overrides are not complete: some background sub-calls ask for a built-in model ID no matter what is set. The gateway's routing table therefore needs both the override names and the built-in IDs that Claude Code requests when no override exists.